The monthly Claude API credit on a Claude Team plan is calculated from the seats on the plan at the start of that billing month, and this rule covers the first credit too. At $20 USD per Standard seat and $100 USD per Premium seat, a team with three Standard seats and two Premium seats receives $260 USD a month. One more Premium seat lifts the next month's credit to $360 USD.